**Draft fragments, then the record, from a child thread**

A terminal tool following a subagent in Claude Managed Agents (beta) can print each fragment from `event.delta.content.text` as it lands, then print the text blocks of `event.content` once `agent.message` delivers the authoritative version. Those fragments come only from the subagent's own thread stream. The Python SDK call that opens it, given the child thread's ID, the session ID, and the preview opt-in, is `client.beta.sessions.threads.events.stream`.

```python
with client.beta.sessions.threads.events.stream(
    child_thread.id,
    session_id=session.id,
    event_deltas=["agent.message"],
) as stream:
    for event in stream:
        if event.type == "event_delta":
            print(event.delta.content.text, end="")
        elif event.type == "agent.message":
            print()
            print("".join(b.text for b in event.content if b.type == "text"))
        elif event.type == "session.thread_status_idle":
            break
```